**I've piled up a lot of skills in Claude Code and suspect some are just eating context. How can I tell which ones to drop?**

Run `/skill-doctor`. For each of your skills, it reports how much context the skill costs and how often it actually gets used. Reading those two together is how you find candidates to turn off, such as a skill that costs a lot and rarely runs.

The command has two requirements: Claude Code v2.1.252 or later, and feature-flag fetching. If you're on an older version, update before trying it.